Checking configured limits works on Google Cloud through two read calls of the Rate Limits API: `GET /v1/organizations/workspaces/{workspace_id}/rate_limits` for a workspace and `GET /v1/organizations/rate_limits` for the organization. An administrator there can also create, get, list, update and archive workspaces, manage external keys for customer-managed encryption keys (CMEK), query the beta Usage and Cost Analytics API or the legacy usage report, and route OpenTelemetry traces to an observability platform with telemetry destinations. These Admin API endpoints are callable on Claude Models on Google Cloud (Anthropic managed).